Yuki teaches a programming course and generates code walkthroughs with Claude Code from a batch script. She wants to see which response styles are on offer and switch between them without opening an interactive session.

The `/output-style` command covers both needs in `-p` mode, Claude Code's non-interactive mode. Given alone, it lists the output styles:

```bash
claude -p "/output-style"
```

Given with a name, in the form `/output-style <style>`, it switches to that output style. Yuki runs the listing first, then replaces `<style>` with one of the names it shows.

This requires Claude Code v2.1.269 or later. If the command doesn't behave this way on a classroom machine, the installed Claude Code version is the first thing for her to check.